**Retiring a service account through the Claude API**

When an organization on the Claude API no longer needs one of its non-human identities, such as a deploy bot, it can archive that service account. Place the account's ID, a string, in the `service_account_id` position of the URL path and send a POST request to the route ending in `/archive`:

```
POST /v1/organizations/service_accounts/svac_01SDCCSbTxrXDpWc1phhtcfK/archive
```

This operation is the beta endpoint named Archive Service Account. Authenticate with an `org:admin` OAuth access token rather than an Admin API key.